**Settled results at the budget: stored, not acted on**

A settled result is a tool outcome, sent as `user.tool_result` or `user.custom_tool_result`, that completes work a Claude Managed Agents (beta) session already had in progress. The budget doesn't block it, so a client can deliver one while the session is at its cap. The platform records the result and issues no new model request, and the session remains paused at its budget. Continuing requires a session update that changes or removes the budget.